**In the Google Cloud console there's a Claude option labeled "Anthropic managed." I'm new to all this. Is there a walkthrough from zero to a working call?**

Yes. That label marks Claude Models on Google Cloud (Anthropic managed), in which Anthropic operates the Claude API and you use it through your Google Cloud project. Its guide explains how to set up your account and then make a first request:

https://platform.claude.com/docs/en/build-with-claude/claude-models-on-google-cloud/anthropic-managed

Requests on this offering have the same format as the Claude API, with `model` in the request body and an `anthropic-version` header. They go to `claude.googleapis.com`, and the URL includes your workspace ID. Claude models in Model Garden are the separate Google managed offering, which has a guide of its own.